**Where vulnerability detection happens for a packaged MCP server**

Vulnerability detection for a packaged Model Context Protocol (MCP) server takes place where the package is hosted. Suppose a `weather-mcp` package lives on npm, and an entry in the MCP Registry (the official MCP server metadata repository, in preview) maps the "weather v1.2.0" server to `npm:weather-mcp`. In that case npm runs its own security scanning, and the MCP Registry leans on it. The same arrangement covers PyPI, Docker Hub and the other underlying package registries, which are one of two groups the MCP Registry entrusts with scanning.